**A relaunch offer although automatic updates are off**

A school district turns off Claude Desktop's automatic updates with the managed key `disableAutoUpdates` and installs new versions itself. Its technician used to email teachers after each rollout, asking them to quit and reopen the app, because many had it running all day.

Claude Desktop v3.6556.1 (2026-10-22) changed the behavior under `disableAutoUpdates`. When a newer version is installed while Claude is open, the app offers to relaunch into it. A teacher who sees that offer can accept it to start using the version that the district installed.

The change covered macOS, Linux, and the MSIX package on Windows. The technician confirms that the district's Windows machines use the MSIX package before he drops the reminder email for them.